**Decision guide: which Compliance API activity type answers your question?**

The `activity_types[]` query parameter of `GET /v1/compliance/activities` filters the Compliance API feed by type. These questions about Claude Code agents, Slack and cloud sessions each map to a specific type.

**Did an agent lose its Slack assignment?** Use `ccr_agent_slack_binding_deleted`. It gives the `agent_id`, `slack_team_id` and `slack_channel_id`, and the channel ID is empty when the removed assignment covered the entire workspace.

**Was a particular person put in charge of a channel, or taken off it?** Use `ccr_channel_manager_added` and `ccr_channel_manager_removed`. An org owner or admin triggers them by assigning or unassigning one member to manage one channel's Claude-in-Slack configuration. The member is in `user_id`, alongside `slack_channel_id`, `slack_team_id` and the channel's `agent_id`.

**Did a role's channel list change?** Use `ccr_role_channel_assignment_updated`, emitted when an owner or admin sets or replaces the Slack channels that holders of an RBAC (role-based access control) role may configure through the delegated Claude-in-Slack channel-manage surface. Compare `previous_channel_count` with `channel_count`.

**Did a role's channel assignment get removed outright?** Use `ccr_role_channel_assignment_deleted`. The assignment row is gone and the role grants zero channels. `role_id` names the role, and `previous_channel_count` counts the (team, channel) pairs it held.

**Did one cloud session message another?** Use `ccr_cross_session_message_accepted`. It covers a message sent from one of a user's Claude Code cloud sessions and accepted into another session of the same user that requires a trusted device. A cloud session has no device, so the server verified that the sender also requires one. You get `message_id`, `sender_session_id` and `target_session_id`, but not the message text.